Midway through a debugging session in her terminal, Ingrid wants Claude Code to look at a vendor's sample project that she just unpacked elsewhere on her disk. She types `/add-dir` for that folder and gets a question about whether she trusts it, which she hadn't seen on earlier versions.

The prompt comes from workspace trust, Claude Code's record of the folders a user has accepted as trusted. On Claude Code v2.1.326 or later, adding a folder that workspace trust doesn't cover makes Claude Code ask the user to trust that folder first. The check applies in interactive terminal sessions, both to the `/add-dir` command used during a session and to `claude --add-dir` used at startup. Ingrid sees it because her existing workspace trust doesn't extend to the vendor's folder.